Whether saving also deploys the remote Microsoft 365 connector depends on where an administrator adds it for Claude Desktop on 3P. **Save Changes** in the in-app configuration window, after **Connectors > Add server**, must be followed by deployment through the organization's device-management tool. **Save changes** in the Enterprise Admin Console deploys by itself; the server is added there from **Organization settings > Desktop 3P > Connectors** with **Add** under **Managed MCP servers**. Both routes lead to the same choice: **Microsoft 365** under **Remote templates**.